When a user types `/deploy staging v1.2.3` in Claude Code, the example deploy command from the plugin-dev plugin (anthropics/claude-plugins-official) needs to place the environment and the version at separate points in its prompt. It does so with the line "Deploy to $1 environment using version $2", where `$1` stands for the first value typed and `$2` for the second. These placeholders are positional arguments, and the frontmatter field that labels them in brackets is `argument-hint`:

```markdown
argument-hint: [environment] [version]
```